**Default effort level for a custom role**

The default effort level of a Claude Enterprise custom role is the effort level at which new conversations on that role's default model begin. A role can have its own value, separate from the organization's default effort. There is an upper limit: it can't be higher than the organization's effort cap for the default model, which is the highest effort level the organization allows on that model. Like every custom role setting, it affects only members whose role is set to "Custom."